# Comparison: client setup by deployment type for self-hosted Claude Managed Agents

What a client needs from a self-hosted Claude Managed Agents server varies with how the server was deployed. In each case the SDK and the `ant` CLI read `ANTHROPIC_BASE_URL` (the server address) and `ANTHROPIC_API_KEY` (the server API key).

| | Quickstart stack | Kubernetes (Helm charts) |
| --- | --- | --- |
| Variables | Address `http://127.0.0.1:8400`, key from `.env` | The same two variables |
| Condition | Run the exports in the directory that holds `.env` | Leave the port-forward running |
| Environment created for you | `compose-sandbox` | `default` |

The quickstart commands are:

```bash
export ANTHROPIC_BASE_URL=http://127.0.0.1:8400
export ANTHROPIC_API_KEY=$(grep '^CMA_SERVER__API_KEY=' .env | cut -d= -f2)
```

## From environment name to ID

Starting a session takes the ID of an agent and the ID of an environment, and the table gives only environment names. The command `ant beta:environments list` prints names and IDs together. A team that runs its own workers uses the ID that the admin CLI printed when it set them up.

## What is common to both

**Raw HTTP.** Requests written by hand, such as a cURL call that creates an agent, carry their own URL. Wherever it says `https://api.anthropic.com`, substitute `$ANTHROPIC_BASE_URL`.

**Watching a session.** In a browser, open the console on your server, select **Sessions**, and pick the session. Sessions started with the server API key are listed for administrators only. In a terminal, pass the session ID to `ant beta:sessions connect`:

```bash
ant beta:sessions connect sesn_011CZkZAtmR3yMPDzynEDxu7
```

Either view tells you the session's status.